`fetchOptions.dispatcher` is where the Anthropic TypeScript SDK takes an `Agent` from undici version 7 to raise Node's own `fetch` limit. On Node.js, `fetch` has a 5-minute limit separate from the SDK's `streamIdleTimeout`, the time a started stream may go without data. Going past 5 minutes therefore means raising both, with `bodyTimeout` on the `Agent` handling Node's side. This client sets each to 15 minutes:

```typescript
import { Agent } from "undici"; // version 7

const client = new Anthropic({
  streamIdleTimeout: 15 * 60 * 1000, // 15 minutes
  fetchOptions: { dispatcher: new Agent({ bodyTimeout: 15 * 60 * 1000 }) } // Node's own limit
});
```